The three credentials of self-hosted Claude Managed Agents each have their own holders:

| Credential | Held by |
| --- | --- |
| Server API key | Your applications, the `ant` CLI, and the admin CLI (`cma-server-admin`) |
| Inference credential | The server (`cma-server`) |
| Environment key | Workers that poll the server |

The first authenticates requests to your server, the second authenticates the server's model calls, and the third authenticates one environment's work queue and sessions.